"It always stops at twenty," says Amara, a platform engineer at a game studio. She knows her team has created far more environments than that, yet each request to the Claude API returns exactly 20 of them.

That number is the default of `limit`, an optional numeric query parameter of the beta List Environments endpoint, `GET /v1/environments`. It sets the maximum number of environments returned by a request, and it accepts values from 1 up to 1000. To receive as many as 200 at once, Amara writes:

```bash
curl "https://api.anthropic.com/v1/environments?limit=200" \
    -H 'anthropic-version: 2026-10-21' \
    -H 'anthropic-beta: managed-agents-2026-04-01' \
    -H "Authorization: Bearer $ANTHROPIC_API_KEY"
```

Because 1000 is the ceiling, a longer list still needs pagination: the `next_page` value of one response goes into the `page` parameter of the next request.